A factory-monitoring vendor has a Java dashboard and a Rust collector, and both should turn machine alerts into plain-language notes using Claude through the company's AWS account. The Java build lists a single Anthropic dependency, and the developer wonders whether that is enough.

The beta SDK client for Claude Platform on AWS takes two entries in each of these languages. Java projects add both artifacts, shown here for Gradle:

```kotlin
implementation("com.anthropic:anthropic-java:3.27.0")
implementation("com.anthropic:anthropic-java-aws:3.27.0")
```

Maven builds declare the same pair, with group ID `com.anthropic`, artifact IDs `anthropic-java` and `anthropic-java-aws`, and version `3.27.0`.

Rust projects enable the `aws` feature on the `anthropic` crate and add `tokio` with two features:

```bash
cargo add anthropic --features aws
cargo add tokio --features macros,rt-multi-thread
```

The dashboard then uses `AwsBackend` and the collector uses `aws::Client`. These handle SigV4 signing, the region-based base URL, and the `anthropic-workspace-id` header.